Client-side fallback is the pattern to implement when an application needs to fall back between Claude models on Amazon Bedrock's `bedrock-runtime` endpoint. As the name says, the fallback logic lives in the client. It takes the place of server-side fallback, which is requested with the `fallbacks` parameter and is not supported on this endpoint for the `InvokeModel` and `Converse` APIs.